Token counting, the Claude Platform feature that estimates a message's input tokens before sending, is offered for the Messages API and is not available in Managed Agents. The endpoint, `/v1/messages/count_tokens`, takes the same structured inputs that create a Messages API message, including system prompts, tools, images and PDFs. An application built on Managed Agents should not be designed around this feature.